A notification POSTed over MCP's Streamable HTTP transport is not exempt from method mirroring. When the JSON-RPC body contains `"method": "notifications/initialized"`, the HTTP request must repeat that value as `Mcp-Method: notifications/initialized`, exactly as an ordinary request repeats its own method. The rule comes from Model Context Protocol proposal SEP-2243, "HTTP Header Standardization for Streamable HTTP Transport", which was created on 2026-02-04 and reached Final status. Protocol changes made after finalization are not reflected in that SEP and appear in the current specification and its changelog.